Checking whether a contract has already expired requires knowing today's date, and agents inside a Claude Managed Agents (beta) dynamic workflow run lack that knowledge. No `bash` tool is needed to fix it. The workflow itself is currently able to read the clock, in UTC, with the caveat that the API makes no promise about this behavior. One system prompt sentence puts it to use: "Take the current time inside the workflow and give the date and time to every agent."